**Lecture notes: dynamic filtering in Claude's web search**

**1. The setting.** Web search and web fetch are server-side tools on the Claude API. A developer puts the definitions in `tools` and writes no search or retrieval code, since Claude handles queries, fetching and result processing automatically.

```json
[
  { "type": "web_search_20260318", "name": "web_search" },
  { "type": "web_fetch_20260318", "name": "web_fetch" }
]
```

**2. The mechanism.** Dynamic filtering adds a step between the search and the context window. In that step Claude writes and executes code that filters the search results before they enter context. Two benefits follow: better accuracy and better token efficiency.

**3. The two conditions.** The model has to be Claude 4.6 or later, and Fable and Mythos models count. The tool version has to be `web_search_20260209`, `web_fetch_20260209` or something later, as the definitions above are.

**4. What is not a condition.** Students often expect a switch, given that the feature executes code. The filtering is part of these tool versions and turns on by itself. A request needs no beta header for it, and it needs no separate `code_execution` declaration.

**5. The older version.** `web_search_20250305` is the previous web search version and can still be declared. It has no dynamic filtering.

**Check yourself.** A request runs on a Claude 4.6 model and declares `web_search_20250305`. Is filtering active? It is not, because the tool version lacks it. Changing the `type` to `web_search_20260318` satisfies the second condition, and nothing else has to be added.